To bring clinical trial search to a Claude Team or Enterprise organization, the Owner works from the admin area. Under Admin settings > Connectors, the Owner selects "Browse connectors", picks "ClinicalTrials.gov" from what appears, and finishes with the "Add to your team" button. That sequence adds the ClinicalTrials.gov connector, Claude's link to a registry of over 500,000 trials.